"More ways to work with Claude: Sheets, Whiteboards, and Interactive Connectors" is an Anthropic article announcing an expansion of what Claude can do for teams. It introduced three new artifact types, Claude Sheets, Claude Whiteboards and Claude Data, along with an upgrade to interactive connectors, and it said Claude Meetings was coming soon. Anthropic framed the release around Claude Code, which it said had moved engineers from manually coding line by line to describing ideas and reviewing what Claude built. The company's stated goal was to bring that same change to every team.